# Decision guide: is the project's evaluation framework sound?

The Optimization Function Selection skill in Anthropic's bio-research plugin (knowledge-work-plugins repository) offers warning signs and indicators of good shape for a research project. An optimization function here means the two-axis framework used to judge impact, such as basic science, technology development or invention. The questions below sort the skill's criteria into checks.

**Can the researcher say which framework applies?** Being unable to articulate it is a warning sign. A clear statement of the optimization function indicates good shape.

**How does the project score?** LOW on both axes is a warning sign, while MEDIUM-HIGH on at least one axis is a good indicator. A weak score on a single axis is acceptable under the principle "Either Axis Suffices," which says that scoring well on one axis is enough.

**Does the framework fit the kind of project?** A mismatch between project type and evaluation framework counts as a warning. The skill separately names one form of it: using basic science metrics for a tool, or tool metrics for basic science. A framework that matches the project type is the healthy state.

**Do the people involved agree?** The skill flags a researcher and principal investigator (PI) who hold different frameworks without having discussed it. Alignment with key stakeholders is the positive indicator.

**Has impact been discussed?** Never explicitly discussing impact assessment is on the warning list.

**Is the framework visible and benchmarked?** Two further marks of good shape are communication that clearly signals the framework and benchmarking against comparable work.